**Claude's Sumo Logic plugin only views dashboards, doesn't it? I figured building them stays manual.**

No, it goes beyond viewing. The Dashboards capability of the Sumo Logic plugin for Claude covers four operations: creating, retrieving, listing and updating dashboards. Each operation has its own tool. `dashboards___createDashboard` creates a dashboard, `dashboards___getDashboard` retrieves one, `dashboards___listDashboards` lists them, and `dashboards___updateDashboard` updates one. Two of the four tools read dashboards and two write them, so you can ask Claude in natural language to build a new dashboard in your Sumo Logic environment or to change an existing one.